Secrets and configuration travel in different requests when a Claude Managed Agents agent uses an MCP server. What the server is called and where it can be reached is part of the agent: `POST /v1/agents` takes its `type`, `name` and `url` inside `mcp_servers`, with no authentication written there. How to authenticate to that URL is kept in a vault, a store of credentials that a session attaches. The attaching field is `vault_ids` on `POST /v1/sessions`. Managed Agents is in beta, so both requests send `anthropic-beta: managed-agents-2026-04-01`.

```json
{
  "agent": "agent_abc123",
  "environment_id": "env_abc123",
  "async_tools": { "type": "enabled" },
  "vault_ids": ["vlt_abc123"]
}
```